Forty-eight hours to start reviewing and 7 days to act and report back are the time limits for a provider whose Constrained Offering is flagged by Anthropic in the Cyber Defender Program. Acting means mitigating the activity behind the flag, which can include suspending an Approved End Customer or user when that is warranted. Reporting back means sending Anthropic a written disposition with findings and any relevant mitigation actions. The limits apply to each misuse or safety signal, automated ones included, under the misuse monitoring clause of the Anthropic Cyber Defender Program Requirements.